**My plugin upload collided with an existing name. Does the error say which plugin has it, and what do I give support if I'm stuck?**

It can. Errors from the Claude Enterprise Plugins API follow the standard Claude API shape. When one status has several causes that you would handle differently, `error.details.error_code` names the cause, and `error.details.plugin_id` or `error.details.plugin_version_id` appears when the cause involves a plugin or version:

```json
{
  "type": "error",
  "error": {
    "type": "invalid_request_error",
    "message": "...",
    "details": {
      "error_code": "plugin_name_taken",
      "plugin_id": "plugin_01Hq3vX8kZcN2mB7pR4tY9wL"
    }
  },
  "request_id": "req_018EeWyXxfu5pfWkrYcMdjWG"
}
```

Here `plugin_id` identifies the plugin that holds the name. For support, quote the top-level `request_id` from the response body.